**Textbook passage: what surrounds an MCP tunnel install in Claude Enterprise**

An MCP tunnel in Claude Enterprise is served by a tunnel stack, the software that your organization installs and operates. Where that stack runs decides the deployment route. Helm puts it on a Kubernetes cluster, and Docker Compose puts it on a Linux host. Neither route stops once the software starts: setup on both includes a test tool call.

Three subjects sit around the install itself.

*The network.* An install has network requirements, and they fall into three groups: hostnames, ports, and forward proxy settings. The forward proxy here is a network matter and should be kept apart from the tunnel's own proxy, which in the current release is the `tunnel-gateway` image. One related access rule also applies: the organization's IP allowlist covers connect tokens, so an install that uses a connect token needs an entry.

*The configuration.* What an operator configures is described in two parts, the proxy settings and the chart values. On Helm, upgrade commands use `values.yaml` and the name `mcp-tunnel` unless the install was given another name. On Docker Compose, they run in the install's deployment directory.

*The certificates.* The feature sets certificate rules, and they apply to two items: the organization's CA (certificate authority) and the server certificate. A CA that satisfies the rules doesn't excuse a server certificate that breaks them, because both have to comply.

**Check your understanding.** A team runs one Linux host and no cluster. Its route is Docker Compose, and the setup still runs through the test tool call. Before deploying, the team reviews hostnames, ports, and forward proxy settings, and checks its CA and server certificate against the rules.